The text content block of a Claude API response can hold JSON with the fields that a developer described in advance, such as a plan name and a flag for whether a demo was requested. The description travels with the request, written either as a JSON schema or as a type in the application's language, for example a Pydantic model in Python. Rare mismatches are possible. This part of structured outputs is called JSON outputs.